**Our customer-managed key encrypts the tunnel's name, so the tool calls flowing through that tunnel must be under our key too, right?**

That doesn't follow. For MCP tunnels in Claude Enterprise, MCP requests and responses follow the encryption key coverage of the Claude product that sends them. To learn which key covers a tool call, check the key coverage of the product that the member is using.

The tunnel's own records follow a different rule. With customer-managed encryption keys, your key encrypts the tunnel names and certificate authority (CA) certificates that you add while the key is active. Anthropic's key encrypts token names, certificate fingerprints, and connector URLs.